**I consult for several companies and want one script that sets Claude Tag host rules for all of them. Will it run against any client's organization?**

Only against clients that are Claude Enterprise organizations. The Claude Tag API is restricted to them, and the restriction covers the operations on a Bundle's domain entries, the rules that allow or block Claude's network requests to named hosts. Confirm each client's organization type before you promise the automation.

The API is also still in beta, identified by the beta header `experimental-claude-tag-2026-10-21`. In the Python SDK, the domain operations sit under the beta namespace, at `client.beta.organization.claude_tag.bundles.domains`, and they authenticate with an Enterprise Admin API key.